**How long review files live in an Amazon S3 bucket under Enterprise Frontier Safeguards**

Enterprise Frontier Safeguards (EFS), a beta feature, offers customer-owned storage, which keeps a workspace's data in a bucket in your own cloud account. For Amazon S3, the Claude Console supplies a setup file as a CloudFormation template or a Terraform file. Exactly one value in that file is yours to choose: `ReviewExpiryDays` in CloudFormation, spelled `review_expiry_days` in Terraform.

The value counts the days after which Safety Case files and your team's responses expire. It defaults to 2,555, roughly 7 years, and can go as high as 9,999. Summaries follow a shorter clock: a summary expires after 28 days whenever that comes before the number you set. At the default, a summary therefore expires in four weeks while a Safety Case file lasts for years.

Expiry doesn't erase a file straight away. A file that has expired, been replaced, or been deleted remains as an earlier version for the same number of days again. For a summary, the earlier version remains 3 days at most. Removing a file immediately means deleting every one of its versions.

The number also reaches backward. Changing it affects files that are already in the bucket as well as future ones, so lowering it can expire older files and remove their earlier versions.